Debugging a failed agent means learning why the model decided as it did and how context moved through its multi-step reasoning, in addition to what happened. A stack trace alone cannot show this, since AI systems are non-deterministic and their reasoning is opaque. What teams must see includes token consumption, retrieval contexts, prompt chains, model decision paths and the whole reasoning workflow. Standard practices such as distributed tracing, centralized monitoring and structured logging do not cover these challenges, and traditional application performance monitoring tools were not designed for them. Anthropic's guide "Building effective AI agents" makes this argument for observable systems.